How an invention works, what problem it solves and which components it has are the details worth including in a patent query written in prose. Supplying them produces better results when the search is semantic and not keyword-based. That guidance comes from the marketplace listing for Patlytics, the Claude plugin for prior art, claims and portfolio search, and it applies to that connector's search.